**Q: When the decision stage of Anthropic's prior auth skill finishes, what files does it leave behind?**

Two files. The Prior Authorization Review skill, a Claude Code skill in Anthropic's anthropics/healthcare GitHub repository, helps health insurance payers review providers' prior authorization requests. Its second stage, Subskill 2 (Decision & Notification), creates:

- `waypoints/decision.json`, the final decision record
- `outputs/notification_letter.txt` or `.pdf`, the provider notification

The JSON record groups its fields under `decision`, `rationale`, `audit` and `notification`, alongside `request_id` and `decision_date`. The letter can be either a text file or a PDF. Under the skill's disclaimers, its recommendations are drafts, and the payer organization remains fully responsible for final authorization decisions.